**Q: I know Datadog's log query language well. Is it safe to assume span searches read the same way? I also need to piece a whole trace together.**

Yes, span query syntax mirrors log query syntax. The datadog-api skill in Anthropic's claude-tag-plugins repository gives this example of a span query:

```
service:web resource_name:"GET /users" @http.status_code:>=500
```

It filters on the service `web`, the resource name `GET /users`, and HTTP status codes of 500 or higher. To reconstruct a trace, search spans with `trace_id:<id>` as the query and sort the results by `timestamp`. Span searches go to `POST /api/v2/spans/events/search`, or to `GET /api/v2/spans/events` with `filter[query]`-style params.